When an organization has not yet set up Claude Science, the research plugins and viewers for Claude chats, a member can ask an Owner for it, provided the organization allows such requests. The member selects **Request access** at claude.ai/science. Team plan members might also see Claude offer the same option during a chat on their computer. Owners looking for these requests open **Organization settings**, go to **Notifications** or **Home**, and check the **Requests** tab.